**Q: Where do subagent files go, according to the claude-code-setup plugin?**

They go in the `.claude/agents/` directory. The plugin's claude-automation-recommender skill covers placement in its `subagent-templates.md` reference file, which shows one Markdown file for each subagent (a specialized Claude instance with its own context window and tool access), named after the agent:

```
.claude/
└── agents/
    ├── code-reviewer.md
    ├── security-reviewer.md
    └── test-writer.md
```

The three files in this layout match the skill's Code Review Agents: code-reviewer, security-reviewer and test-writer. The skill itself is read-only, so it analyzes a codebase and recommends agents but doesn't modify files.